**Showing plan meters without hard-coding them**

Diego built a status sidebar for his studio's game-scripting agent. He hard-coded two bars, sorted them alphabetically and wrote his own captions, and now he wonders how to handle meters he never planned for.

With the TypeScript Agent SDK, the answer is to stop deciding. `SDKUsageReport.rate_limits.limits` contains the usage rows exactly as the server sent them. The server determines which meters apply, along with their scope, labels, severity and order, so an application should render the rows verbatim. Diego replaces his fixed bars with a loop over the array, in the order received.

He also separates two empty states. An empty array means the server reported no meters. A `null` value means Claude Code has no rows to report. `SDKUsageReport` is the structured `/usage` report; it is experimental, may change shape, and is exported from Agent SDK v0.3.273 onward.